**I'm writing our incident runbook. We have several linked Claude Enterprise organizations. Can one admin key handle forced sign-outs in all of them?**

No. The beta sign-out endpoint, `POST /v1/organizations/users/{user_id}/sign_out`, requires the `write:members` scope, and an Enterprise Admin API key with that scope works only in the organization where it was created. Each linked organization therefore needs its own key, and that organization's primary owner is the one who creates it.

Get those keys created ahead of time, before an incident calls for them. Select `read:members` as well when creating each one. The sign-out request takes a member ID, and that extra scope lets the same key look the member up by email address through `GET /v1/organizations/users`.